With `response_inclusion` at `"excluded"`, the Claude API omits nested pairs of `server_tool_use` and result blocks for web fetches. Removal applies only where a completed code execution call in the same response consumed the fetch result. The option suits agentic workflows with no use for raw page content, and it needs `web_fetch_20260318` or later. Microsoft Foundry deployments hosted on Azure don't support it.

```json
{
  "tools": [
    {
      "type": "web_fetch_20260318",
      "name": "web_fetch",
      "response_inclusion": "excluded"
    }
  ]
}
```